Thousands of interface strings pass through a mobile app localization agent in a single job. Partway through, the server summarizes the conversation, and soon afterwards `claude-opus-5-6` starts reporting progress and winding down. The developer had expected the shorter context to restore the token allowance.

Task budgets do not work that way. The budget, set in `output_config.task_budget` under the beta header `task-budgets-2026-03-13`, covers one agentic turn: all of Claude's work in response to one user message without tool results. Server-side compaction, which summarizes earlier conversation content, does not reset the budget when it happens during a turn. Tokens the turn consumed before the compaction still count against it.

The developer should size `total` for the entire job, including the thinking, tool calls, tool results and output on both sides of any compaction. A generous figure leaves Claude room to pace itself.